A RAG application built over educational material, financial or legal documents, or a company's internal knowledge base can use the same retrieval improvements as one built over source code. The Claude Cookbook's contextual retrieval guide (September 13, 2024) uses 9 codebases as its worked example and states that its methods carry over to such data types. Those methods are Contextual Embeddings, Contextual BM25 and reranking.